A business school lecturer is preparing a class on how sales software changed once language models arrived. She wants a practitioner's account of where the technology mattered, not only the obvious use of drafting emails.

Tyler Phillips, AI Product Lead at Apollo, a sales engagement platform that uses Claude, named three areas in Anthropic's customer story about the company. "When LLMs came on the scene, it unlocked three things for us: Improving the underlying data layer for better lead discovery, enabling smarter prospect research, and fundamentally enhancing the quality of sales messaging." LLMs are large language models. In Phillips's account, the first gain concerned the data that helps sellers find leads, the second concerned learning about those prospects, and the third concerned what sellers actually write to them.